A restaurant chain's ordering system posts a chat message whenever its nightly supplier-order agent fires. The webhook handler receives the notification, then lists recent runs and guesses from timing which one the event meant. When a manager starts a manual run near the scheduled time, it sometimes picks the wrong one.

In Claude Managed Agents (beta), each trigger attempt of a deployment writes a `deployment_run` record, and a `deployment_run.*` webhook event carries that record's ID as `data.deployment_run_id`. The handler reads the field and fetches exactly that run with GetDeploymentRun:

```
GET /v1/deployment_runs/{deployment_run_id}
anthropic-beta: managed-agents-2026-04-01
```

The record holds either the created `session_id` or an `error.type`, which the chat message can report. The SDK method is `client.beta.deployment_runs.retrieve` in Python and `client.beta.deploymentRuns.retrieve` in TypeScript.